The workspace is the wrong place to switch Claude off when preparing to remove a Slack channel through the Claude Tag API, a beta for Claude Enterprise organizations only. Make the change on the channel. If Claude is still on when the request arrives, nothing is removed, and it makes no difference whether the channel stored that setting or inherited it. Apart from organizations with a restricted compliance configuration such as zero data retention, the response in that situation is `400` with `slack_channel_enabled`.